**If I just ask the TRES report advisor for "historical balances" with no other detail, it'll point me to Time Capsule by default, won't it?**

Yes. The tres-report-advisor skill, part of the TRES Finance plugin for Claude Code, instructs Claude to recommend Asset Balances with Time Capsule by default when someone asks for historical balances and has no specific need for commit-based data. That option generates a `HISTORICAL_BALANCE` report and reconstructs balances without requiring a prior commit on the date. The default applies only when commit data isn't required. If you need the exact data that was collected at a particular commit, the fitting report is Asset Balances - Archives (`ARCHIVED_BALANCES`).